At the `Enter a value:` prompt, a developer for a crop-forecasting service hesitates. Terraform's plan says one grant "is tainted, so must be replaced." The file came from the Claude Console and manages a Google Cloud Storage bucket for customer-owned storage in Enterprise Frontier Safeguards (beta), where a workspace's Sealed Safety Data is kept.

That plan should not be applied. The next move depends on whether the grant exists in Google Cloud:

- If the grant is there, run `terraform untaint` with the grant's address.
- If it is missing, run `terraform state rm` with the grant's address, then apply again.

The developer should also never run `terraform taint` or `terraform apply -replace=...` on a grant. Changing what the file created can lose data or end Anthropic's access to the bucket.